Thinking blocks can be dropped quietly from some Claude Opus 5.6 requests whose earlier content was edited. Where a regular request would by default get the "bound to a different conversation" 400 error for a changed `system` prompt, `tools` list, or prior message, these requests get no error by default, and the API can discard the blocks that fail the prefix check. This handling applies to items submitted through Message Batches.